**We use async tools in Claude Managed Agents. I expected every tool confirmation to open a new turn span, but sometimes it doesn't. What's the rule?**

It depends on the thread's state. When the thread is already `running` as it reads a `user.tool_confirmation`, the Claude API starts no `anthropic.session.turn` span, and the tool use and its confirmation can share one turn span. When the confirmation moves an idle thread to `running`, a turn span starts, even if other calls are still waiting on your application. Either way, the OpenTelemetry tool span's parent is the turn span for the turn in which the tool runs. The script that the agent writes to call its tools gets no span.